`caching` is an optional field of the advisor tool (`type: "advisor_20260301"`) in Claude Platform's beta Messages API. It takes a `BetaCacheControlEphemeral` object and turns on caching for the advisor's own prompt. Once it is set, each advisor call writes a cache entry at the given TTL (time to live), so subsequent calls in the same conversation read the stable prefix. Without `caching`, the advisor prompt is not cached. The tool's `cache_control` field has the same object type but is a separate field.